`client.messages.create` in the Anthropic Ruby SDK produces a summary of a Files API PDF when the user message holds two blocks: a `document` block that references the file and a `text` block with the instruction. Here `file` is the object returned by `client.files.upload`, the model is `claude-opus-5-6`, and `max_tokens` is 16000. The Files API needs SDK 1.64.0 or later and no beta header.

```ruby
message = client.messages.create(
  model: :"claude-opus-5-6",
  max_tokens: 16000,
  messages: [{
    role: "user",
    content: [
      { type: "document", source: { type: "file", file_id: file.id } },
      { type: "text", text: "Summarize this document." }
    ]
  }]
)
```